To make sure that Messages API requests authenticated by CLI sign-in use your Enterprise Frontier Safeguards (EFS) workspace on Claude Platform, tie the sign-in to a CLI profile for that workspace. The check is worth doing because a request through another workspace can succeed without EFS. After signing in under the profile, switch to it with one `ant` command and verify with a second:

```bash
ant profile activate <profile>   # activate the workspace's profile
ant auth status                  # confirm
```